**Q: OAuth access tokens expire. If the Sentry triage agent on Claude Managed Agents runs on a schedule with nobody watching, who renews its Sentry token?**

Anthropic does. In the Sentry triage quickstart (`managed-agents/sentry` in anthropics/claude-quickstarts), the credential stored in the Anthropic vault holds two tokens for Sentry's MCP server: an access token and a refresh token.

Before a session connects, Anthropic re-resolves that credential. If the access token has expired, Anthropic exchanges the refresh token at the token endpoint recorded in the credential. As long as that exchange succeeds, no user action is involved. The condition matters: you need to re-authenticate once the exchange stops succeeding.